**How many Admin API keys does a project tagging job need if we have three Claude organizations linked under one parent?**

Three, one for each linked organization. For the project tag endpoints on Claude Platform (beta, header `ce-project-tags-2026-10-09`), each Claude organization linked under a parent organization needs its own Admin API key. The shared parent doesn't remove that requirement.

In practice, record which organization each claude.ai project belongs to alongside its project ID. Your job can then group the projects by organization and send each request with the Admin API key for that organization.